**We turned on External sharing in Claude last week, so shouldn't people already be able to invite a named contractor to an artifact by email?**

Not from that setting alone. On Claude Team and Enterprise plans, email invites have their own switch, Email invitations outside your organization, in Organization settings > Artifacts. It lets users invite specific outside people to an artifact by email, and each invited person signs in to Claude with the address that was invited.

External sharing covers something different: sharing with anyone who has the link. The two are independent, so enabling one leaves the other unchanged. Check Email invitations outside your organization directly and turn it on if you want users to invite your contractor.